A developer trims the output of a Claude API meeting-summary tool, sees it finish sooner in timed runs, and wants to announce a win. The project has nothing that scores the summaries.

Without an eval, a test showing that quality held, no latency change to a Claude API application counts as a win, and none is safe unchecked. `/claude-api latency-optimize` reports such timings as directions and labels them:

```
quality not checked
```

The label travels with the diff, the report and any commit message. Seconds are quoted as a gain only when they were measured.

The workflow still helps. It lists first the options least likely to change the answers and marks those that most need a quality check. Shipping an unchecked change remains the developer's decision, and the workflow makes the diff if she asks, with the label attached.